# Briefing: what a daily-brief run costs

**Subject.** The daily-brief quickstart in `anthropics/claude-quickstarts`, a scheduled Claude Managed Agents deployment that posts a weekday brief to Slack from Slack channels and GitHub pull requests.

**Measured figures.** The quickstart's authors tested a busy day of two channels and two repositories, with around 140 messages and 25 pull requests between them. In their tests:

- A run on Claude Opus 5 cost about $1.50.
- A run on Claude Sonnet 5 cost about $1.00.
- A run that found every source unreadable cost $0.15 to $0.30.
- Doubling the sources raised the cost by roughly a third, not to double.

**Caveat.** These tests predate the change of the default model to Claude Sonnet 5.5. The README therefore tells users to check their own numbers, which `scripts/run.sh` prints for every run.

**Lever.** The `model:` field in `agent.md` trades depth for cost.

**Ceiling.** `deployment.md` caps every run at $5.00. The amount is written as a string in cents:

```yaml
amount: "500"
```

The README suggests tightening this cap after a week of real runs.

**Failure to watch for.** Reaching the budget makes a run pause; it does not fail. Someone watching the Slack channel sees only silence. When a brief goes missing, the place to look is the deployment's runs in the Console.